**What kinds of tools does the Data Analyst plugin (anthropics/knowledge-work-plugins) connect to?**

Four kinds. Anthropic's Data Analyst plugin groups its connectors into categories, and each category has a placeholder, a name starting with `~~` that the plugin's files use to stand for whichever tool the user connects there:

| Category | Placeholder |
|---|---|
| Data warehouse | `~~data warehouse` |
| Notebook | `~~notebook` |
| Product analytics | `~~product analytics` |
| Project tracker | `~~project tracker` |

In every case the placeholder is simply the category's name in lowercase with two tildes in front, spaces included. So a plugin file that mentions `~~project tracker` is referring to the project tracker you connected, whichever product that happens to be.